The environment worker is what brings memory stores into a self-hosted sandbox in Claude Managed Agents. A memory store (beta) is a collection of text documents that persists across sessions. In a self-hosted sandbox its directory is not a live mount. Your worker downloads every attached store before the agent's tools run, then keeps that copy synchronized with the store. Sessions on self-hosted environments can't use memory stores on Claude Platform on AWS or Claude Models on Google Cloud (Anthropic managed).